Before an experimental feature or a new model capability joins the standard Claude API, developers reach it through a beta header. Fast mode, the setting for up to 2.5x higher output tokens per second, needs one in a narrow case only. When the model is Claude Opus 5 and the call goes through the Messages API, add the header named `fast-mode-2026-02-01`. A fast mode Messages API request to Claude Opus 5.5, by contrast, is not listed as requiring it.